Base64 sentinel encoding is the format `=?base64?{Base64EncodedValue}?=` that the Model Context Protocol (MCP) Streamable HTTP transport, revision 2026-07-28, permits in the `Mcp-Name` and `Mcp-Param-{Name}` headers. During header validation, servers MUST decode such a value before comparing it with the request body value. This header, for instance, decodes to `Hello, 世界`:

```text
Mcp-Param-Greeting: =?base64?SGVsbG8sIOS4lueVjA==?=
```

Integer parameter values have their own comparison rule: servers SHOULD compare header and body numerically instead of as strings, which makes `42.0` equal to `42`.